**Q: The notice for my stopped Claude Security scan offers a `scriptPath`. Shouldn't Claude pass that along when it resumes, since it's right there?**

It shouldn't. The continue-scan recipe of the Claude Security plugin for Claude Code tells Claude never to pass `scriptPath` on the resumed `Workflow` call, even when a notice offers it. Passing it runs the session's copy of the script, not the plugin's own. What the recipe asks for is the same `name` and `args` as the stopped call, plus `resumeFromRunId: "<its Run ID>"`. It also asks for `gitFromCwd: false` when the call's `mode` is not `scan` and the working folder is not the call's `scanRoot`.